**A teammate on the Max plan says Claude Code started using fast mode without her touching anything. Bug, or intended?**

Intended. On May 28, 2026, Claude Code made fast mode on Claude Opus 4.8 the default for Max plan users. Fast mode is the option for faster output token generation, and the default was announced for the Max plan specifically.

Two other Claude Code changes arrived the same day. Auto mode, for long-running tasks, was expanded to more users. Workflows also appeared as a research preview, letting you define multistep agentic plans and run them.